Specialized Access is one of the access tiers in the Anthropic Cyber Defender Program Requirements, which cover organizations approved through the Cyber Verification Program to offer managed services or constrained products. A Constrained Offering that makes a Program Model available at Specialized Access must go through a formal review for productizing with Specialized Access capability. Beyond the review, the Customer (the approved organization) must satisfy any added requirements that Anthropic sends in writing. These vary with the product, arrive before the Offering Approval is issued, and must be maintained. This holds under version 1.0, effective November 16, 2026.